Four platforms let you control an agent's tool calls with permission policies, and all four carry beta status: Amazon Bedrock, Claude Models on Google Cloud (Anthropic managed), Claude Platform on AWS, and the Claude API. Expect some differences on Amazon Bedrock, for example in which policy a toolset receives when a request gives it none. These policies are one part of Claude Managed Agents, a beta whose header is `managed-agents-2026-04-01`.